Hoping to keep test spend off the company invoice, a developer at a bike-rental startup replays saved chatbot conversations with the key from his weekend side project, which belongs to a separate Anthropic organization. The run finishes and explains nothing about why the Claude Haiku 5.5 bot loses earlier reasoning.

Preserved thinking, the Claude API check that binds each thinking block to the conversation that produced it, is not diagnosed when a capture is replayed with another organization's key. Such a run teaches nothing about how the app edits its history. A Claude Haiku 5.5 block sent by another account is dropped with the reason `organization_binding_mismatch`, which is different from `prefix_binding_mismatch`, the reason that signals a changed history.

He should rerun `drop_block_probe.py` with a key from the organization that produced the capture. A dedicated key or workspace inside that organization is ideal.